# Troubleshooting: leftover text on screen in Claude Code's fullscreen rendering

**Symptom.** Pieces of earlier output stay visible, or text sits in the wrong place, while you use fullscreen rendering in the Claude Code CLI. Resizing the window clears the fragments.

**Cause.** Fullscreen rendering draws the interface on the terminal's alternate screen buffer and transmits only the cells that differ from the previous frame. Each update is a write aimed at a specific position. Certain terminals coalesce those positioned writes incorrectly, so old characters survive. Windows Terminal and other hosts backed by ConPTY are the most common cases.

**Fix.** Set `CLAUDE_CODE_ALT_SCREEN_FULL_REPAINT=1`. Claude Code then stops sending incremental updates and redraws all cells for each frame.

macOS or Linux:

```bash
CLAUDE_CODE_ALT_SCREEN_FULL_REPAINT=1 claude
```

Windows PowerShell:

```powershell
$env:CLAUDE_CODE_ALT_SCREEN_FULL_REPAINT = "1"
claude
```

**When Windows users can skip it.** Background sessions and agent view already get full repaint automatically on Windows. The variable matters there only for an interactive fullscreen session that you started yourself.

**If the problem remains.** Fullscreen rendering is a research preview. Testing has covered common terminal emulators, and rendering issues can still show up on less common terminals or unusual configurations. Run `/feedback` from within Claude Code, or file an issue at https://github.com/anthropics/claude-code/issues, and give the name and version of your terminal emulator.